The cold-start-interview skill in Anthropic's ip-legal plugin (claude-for-legal repository) follows the writing of the practice profile with an offer to show a tailored list of what the plugin does. It suggests running `/portfolio` first, calling that the fastest read on whether the plugin's portfolio register matches the real one. The offer is meant to fix two problems at once: the user not knowing what to do first, and not knowing what the plugin can do. Claude skips it if the user already named a concrete first task during the interview.